# How to move a screen-automation agent to Claude Haiku 5.5

These steps apply to an agent built on the Claude API that operates a desktop with the computer use tool and currently runs on Claude Haiku 4.5.

**1. Swap the computer tool version.** Requests that still include `computer_20250124` fail with an error on Claude Haiku 5.5. Use `computer_toolset_20260801` in its place. Deployments on Amazon Bedrock have a second choice, since `computer_20251124` also works there.

**2. Note the browser use tool.** It is new with Claude Haiku 5.5 relative to Claude Haiku 4.5. Its arrival demands no edits to existing code, so it does not hold up the migration.

**3. Stop editing history.** Some agents trim or rewrite old turns between steps, for example to shorten an earlier result. On Claude Haiku 5.5, a change to an earlier turn invalidates thinking blocks, the content blocks that carry the model's reasoning. This is a breaking change from Claude Haiku 4.5. If the agent sends thinking blocks back in later requests, the conversation must be append-only: new turns are added at the end and earlier ones stay as they were.

**4. Supply the loop's budget explicitly.** Context awareness tags are not injected on Claude Haiku 5.5, which differs from Claude Haiku 4.5. An agent loop that should work within a stated budget can give the model one through task budgets, a beta feature.

Steps 1 and 3 address breaking changes. Step 2 concerns a new capability, and step 4 a changed behavior.